Two administrators compare notes on rolling out Claude Desktop. Tomás manages a logistics firm where everyone needs the same settings, apart from one analyst group. Hana supports a research institute where every person has a separate gateway credential, each team may use different models, and usage telemetry has to be attributed to individuals.

Tomás should deploy with MDM (mobile device management). When one configuration or a few group-scoped profiles cover the fleet, MDM is simpler, and most MDMs support role-based distribution.

Hana's case fits a bootstrap server, a self-hosted HTTPS endpoint that authenticates each user and returns that user's configuration as JSON. It suits configuration that varies too widely for per-group profiles: per-user gateway credentials, per-team model allowlists, or per-user OpenTelemetry attribution. It also fits organizations that have no MDM at all.